**Crediting the person who started the session**

Amara manages a mobile team and wants the history to show which engineer started the Claude session behind each commit. Her sessions run in a Claude Code self-hosted environment (public beta on Team and Enterprise plans), on runner processes inside the company network.

Starting the runner with `--configure-git` points `core.hooksPath` at a hooks directory that the runner manages. Its `commit-msg` and `prepare-commit-msg` hooks add a `Co-authored-by:` trailer for the session's creator, built from the email in `CCR_SESSION_ACCOUNT_EMAIL`. When that variable is unset, the trailer is omitted.

If the trailer is missing, Amara should also check her image. When it already sets `core.hooksPath` and the runner doesn't use Anthropic-managed git (the git proxy enabled by `--use-anthropic-git-proxy`), the runner keeps her setting, skips installing its hooks, and prints a `[runner:git]` warning.